**Installing a `.mcpb` file in the Claude desktop app**

A `.mcpb` file holds a desktop extension, a local MCP server packaged with MCPB. To install it while signed in to claude.ai, go to **Settings > Desktop app** and select **Manage** next to **Extensions**; if your **Settings** menu has an **Extensions** row, select that instead. Drag the file onto the page, and Claude opens a preview. Select **Install** and confirm. The extension then shows in the list on the **Extensions** page. Your organization can disable extensions or limit which you can install.